**I got a 401 from Amazon Bedrock in Claude Code. That's an expired token, right? So why does it say "AWS authentication failed" instead of "AWS credentials expired or invalid"?**

A 401 from Amazon Bedrock doesn't point to an expired token. Amazon Bedrock reports an expired security token as a 403, never as a 401, so Claude Code files the 401 under `AWS authentication failed`.

Such a 401 typically comes from something else in the request path, such as a corporate proxy, and a credential refresh can't fix that kind of cause. The `AWS credentials expired or invalid` message belongs to Claude Platform on AWS and the Mantle endpoint, which do use a 401 to report an expired token.